A signed, living policy that has been tried against three real situations is the end product. Before the stress test and the signature, the learner determines AI's role in each mode of work, commits to disclosures audience by audience, and lists the triggers for revisiting the document. All of this happens in "Your Personal AI Use Policy", the exercise in the "Putting It All Together" lesson of Claude Academy's AI Fluency for Creative Work course.